**When can the old inference credential be retired?**

An administrator who has just published a new inference credential to Claude Desktop users should leave the old one working for a while. Running apps pick up changed inference credentials only after a restart, and a machine that is switched off has to reach its next launch first. Retire the earlier credential only once every device has relaunched, counting the ones that were off. This is the rule for rotating an inference credential delivered by a bootstrap server, the self-hosted HTTPS endpoint that serves per-user configuration to Claude Desktop.